**Q: I keep seeing "Claude Ship" mentioned. Is it one bot or several, and what does it do with our PRs?**

Claude Ship is a set of three agents that help get your team's GitHub pull requests ready to merge. Code Review looks for problems in the change, PR Steward works on review feedback and failing checks, and Claude Approvals checks the pull request against an approval policy that you write. With all three on, a pull request can go through review, fixes, and an approval decision without your team handling every step by hand. What actually merges still depends on your organization's settings and your GitHub branch rules. Claude Ship is for Team and Enterprise plans. Code Review is generally available, while PR Steward and Claude Approvals are in public beta.